A Zoom meeting bot that wants video frames receives them as planar I420 data, which is YUV 4:2:0. The Zoom plugin's meeting-bots guide, found in the anthropics/knowledge-work-plugins repository, first reads each frame's size by calling `GetStreamWidth()` and `GetStreamHeight()` on the `YUVRawDataI420` pointer. That pointer is the argument of `onRawDataFrameReceived`, the method the bot overrides in a class derived from the Meeting SDK's `IZoomSDKRendererDelegate`.

```cpp
void onRawDataFrameReceived(YUVRawDataI420 *data) override {
    // Format: I420 (YUV 4:2:0) - contiguous planar data
    int width = data->GetStreamWidth();
    int height = data->GetStreamHeight();
}
```